**Migration note: retiring an old user profiles beta header to read enforcement data**

This note applies to Claude API clients that send `user-profiles-2026-09-04`, or an earlier user profiles beta, in `anthropic-beta`. Those requests can't see enforcement actions, the restrictions and bans that Anthropic opens on user profiles.

**With the old beta present.** Responses omit `enforcement_status` and `enforcement_actions`, and the `enforcement_status[]` list filter is rejected with a `400`.

**The change.** Delete that beta value from the header.

**After the change.** Profiles carry `enforcement_actions`, the open actions. Each has an `id`, a `type` of `restriction` or `ban`, a `reason`, `opened_at`, and `expires_at` (or `null`). The `enforcement_status` field condenses the list. This Python helper, which takes a profile parsed as a dict, applies the rule for unfamiliar values:

```python
def effective_status(profile):
    status = profile["enforcement_status"]
    if status in ("banned", "restricted", "unrestricted"):
        return status
    return "restricted"
```

Here `banned` means a ban is open, `restricted` means some other action is, and `unrestricted` means nothing is.

**Backfill.** List profiles with both filters:

```
enforcement_status[]=restricted&enforcement_status[]=banned
```

Stop only when `next_page` is `null`. A page holding fewer profiles than `limit`, even zero, can arrive mid-list.

**Why webhooks don't replace the backfill.** Organization webhooks (beta) define `user_profile.enforcement_action_opened` for newly opened actions, but Anthropic doesn't send it at present. The event also skips older actions: anything opened before delivery was turned on for your organization, or before your endpoint existed, gets no event and is visible only on the profile.